**`plot_performance` in the Claude Cookbook RAG guide**

`plot_performance` is a Python helper in the Claude Cookbook guide "Retrieval augmented generation" for comparing retrieval augmented generation (RAG) methods in a chart. It loads every `.json` result file in `results_folder`, which defaults to `evaluation/json_results`. Files that are not valid JSON, and files lacking a `name` field, are skipped with a printed warning. Passing a list as `include_methods` restricts the chart to results whose `name` is in that list, while the default of `None` keeps them all.

```python
def plot_performance(results_folder="evaluation/json_results", include_methods=None, colors=None):
```